**The EFS CloudFormation stack that succeeded is months older than today's deploy. I used a modified `RoleDigest`. Delete it?**

Don't. For Enterprise Frontier Safeguards (EFS, beta) customer-owned storage on Amazon S3, a stack that predates your first deploy for this bucket is handled according to the `BucketName` value on its **Outputs** tab.

If `BucketName` names a different bucket, leave that stack untouched and run the command from the Claude Console's **Connect storage** dialog for the bucket you're setting up.

If `BucketName` names the bucket you're setting up, your deploy modified the stack of another bucket. Stop there, run no further commands, and contact your Anthropic account team immediately.